**Q: Can I enable fast mode for all my Claude API traffic and forget about it?**

Not as a blanket setting. Fast mode on Claude Platform is available for specific supported models, and some of those need a beta header. It has its own platform availability, access and pricing details, including which tokens the pricing applies to. It can't be combined with certain things, it has rate limits, and it interacts with caching. A fallback pattern is documented too, so plan for that in your code. Anthropic's fast mode documentation also explains what gets faster in terms of output tokens per second versus time to first token, which you should compare with the latency you care about.